Which credential changed, and which vault does it belong to? A vault credential event from the Claude API's webhooks (beta) answers both questions in one payload, whether the credential was created, archived, deleted or failed to refresh. The owning vault is identified by `vault_id`, and the credential that triggered the event is identified by `vault_credential_id`. Alongside these two resource IDs, all `vault_credential.*` events include `organization_id`, `workspace_id` and `id`. That last field is deprecated, and the field named for the event's resource should be used instead.